A podcast studio's show-notes generator starts returning 400 errors the day it is pointed at Amazon Bedrock (`bedrock-runtime`). The prompts are unchanged, and the same request body succeeded on another platform. The culprit is a top-level `cache_control` field. That field turns on automatic prompt caching, in which the system picks the end of the reusable prefix itself, and `bedrock-runtime` is the one platform that rejects it.

The studio can still cache. It deletes the top-level field and uses an explicit cache breakpoint, meaning `cache_control` placed on a content block, such as the system prompt:

```json
"system": [
  {
    "type": "text",
    "text": "Write show notes in the studio's house style.",
    "cache_control": { "type": "ephemeral" }
  }
]
```

On every other platform that serves Claude, the top-level field is accepted and needs no change.